**Learning to call an external API from a Zoom Team Chat bot**

A developer who wants to see how a Zoom Team Chat chatbot works with an outside service needs an example that combines a third-party API with stored data. The Zoom plugin for Claude (part of Anthropic's knowledge-work-plugins repository) points such developers to a bot that searches for images through the Unsplash API, displays them, keeps user preferences and persists data in SQLite or PostgreSQL. That sample, recommended by the plugin's Team Chat samples reference for external API integration patterns, is unsplash-chatbot at github.com/zoom/unsplash-chatbot.